# Parent Level or Organization Level: A Comparison for Claude's Centralized Management

Claude's centralized management, released in beta on November 5, 2026, splits administration between a company's parent organization and the organizations beneath it. The parent organization represents the company across its Claude Enterprise and Claude Platform organizations. The table shows which level handles each item.

| Item | Level |
|---|---|
| Single sign-on | Parent, managed once |
| Directory sync (SCIM) | Parent, managed once |
| Domain verification | Parent, managed once |
| Groups | Parent, managed once |
| Members | Each organization |
| Settings | Each organization |
| Organization-level security controls | Each organization |
| Roles | Each organization keeps its own, and the parent console adds two |

Roles appear at both levels. Every organization retains the roles it has, while the parent console adds a parent organization owner role and a parent organization admin role.

Groups and members sit on different sides of the line. A company manages groups once from the parent instead of in each organization, yet the members themselves remain with their individual organizations.

Managing sign-on centrally does not restrict a company to a single identity provider. Under centralized management, more than one identity provider can be connected.

One parent-level capability depends on the makeup of the company. Compliance API keys that can read data across organizations are created in the parent console, but only if the parent organization includes at least one Claude Enterprise organization.